Ingrid's team tool shows each colleague's usage figures. It displays tidy structured data for some people and plain text for a teammate who uses an API key.

That difference is by design in the TypeScript Agent SDK. Sending `/usage` as a prompt returns an assistant message whose `message.content` holds the report as text. Claude Code attaches `usage_report`, a structured copy typed as `SDKUsageReport` (Agent SDK v0.3.273 or later), only when all of these hold:

- The session authenticates with a claude.ai credential.
- The credential shows a known plan type or carries the `user:profile` scope.
- The account isn't on usage-based billing.

Other sessions, such as API-key sessions, get only the text, as do earlier versions. Read the field when present and fall back otherwise:

```typescript
if (message.type === "assistant") {
  console.log(message.usage_report ?? message.message.content);
}
```